**Decision guide: controlling what an agent may fetch and search**

In the `anthropic_beta_agent` resource of the Anthropic Terraform provider (public beta), several settings under `tools.agent_toolset_20260401.configs` govern an agent's web tools. The questions below point to the right one.

**Should URLs in the text of user messages be fetchable?** Set `web_fetch.url_sources.user_input`. This is a two-way choice between `all`, which is the default, and `none`. No `only` or `except` list exists for user input.

**Should URLs found in `web_search` or `web_fetch` results be fetchable?** Set `web_fetch.url_sources.server_tool_results`. Leaving it alone gives the default, `all`. The other options are `none`, `only` and `except`, and the names in an `only` or `except` list are limited to "web_search" and "web_fetch".

**Should just one of those tools supply URLs?** Name it in `server_tool_results.only.tools`, the list of tools whose results contribute. The list takes 1 to 128 entries with distinct names. If no tool should contribute, choose `none`, because an empty `only` list is rejected.

**Should searches be auto-approved or require confirmation?** That is a separate control, `web_search.permission_policy`, whose options are `always_allow`, `always_ask` and `auto`.

As an illustration, the following attributes inside `url_sources` stop URLs in user messages from being fetched and let only `web_search` results contribute among the server tools:

```terraform
user_input          = { none = {} }
server_tool_results = { only = { tools = [{ name = "web_search" }] } }
```